Priya runs her company's in-house LLM gateway, which enforces budgets for staff who use Claude Desktop. Each week, people message her to ask how much they have left.

Claude Desktop can show each user's limits under **Settings > Usage** if the gateway answers the app's usage request. A Claude apps gateway that sets a spend limit needs no further setup. Priya's gateway is a different one, so she serves `GET /api/oauth/usage` under its base URL, keeping any path in that URL:

```text
Base URL: https://llm-gateway.example.corp/claude
Address:  https://llm-gateway.example.corp/claude/api/oauth/usage
```

Support depends on how users authenticate. Single sign-on with an identity provider, or a credential helper, requires Claude Desktop 19.56994.0 or later. With a static API key or the `x-api-key` auth scheme, Claude Desktop doesn't request the limits at all.